**Prompts for harmless git commands outside your project**

Even git commands that only read, when run by Claude Code in a repository other than the project's or a trusted one, began to ask for approval in version 2.1.325, released November 13, 2026. To stop those prompts for a given repository, name it through the `--add-dir` flag. The `additionalDirectories` setting is the wrong tool for this purpose and leaves the prompts in place.